Priya administers Microsoft Entra for an architecture firm. She revoked the write permissions that let Claude send mail or edit files, but her tenant lets employees approve app permissions themselves, and she wants approval to rest with administrators alone.

The control she needs is requiring assignment on **M365 MCP Server for Claude**, the enterprise application behind Anthropic's remote Microsoft 365 connector for Claude Desktop on 3P. Once an app requires assignment, Microsoft Entra accepts only administrator consent for its permissions, even when the tenant's user consent settings would otherwise let users consent for themselves.

The setting has a second effect: only assigned users can get a token for the app. Priya therefore assigns people first and turns the setting on afterward. This control applies to the connector service at `microsoft365.mcp.claude.com`; for write actions on a FedRAMP or GovCloud deployment, she would contact her Anthropic representative.